**Worked example: reading the token log of a compacted agent run**

This exercise uses figures from the Claude Cookbook tutorial of November 24, 2025 on SDK-based automatic context compaction. There, a Python agent built on the Anthropic SDK (0.74.1 or later) processed five support tickets with `compaction_control` enabled. Compaction means that the history is replaced by a summary written by Claude once token usage crosses a threshold. Part of the log follows.

```
Turn 23: Input=  4,687 tokens | Output=   64 tokens | Messages=13 | Cumulative In=  72,238
Turn 24: Input=  4,914 tokens | Output=  160 tokens | Messages=15 | Cumulative In=  77,152
Compaction occurred! Messages: 15 → 1
Turn 25: Input=  2,077 tokens | Output=  496 tokens | Messages= 1 | Cumulative In=  79,229
Turn 26: Input=  2,942 tokens | Output=  438 tokens | Messages= 3 | Cumulative In=  82,171
```

*Step 1: find the event.* Between turns 24 and 25 the message count fell from 15 to 1. That was the second compaction, and the one remaining message was the summary.

*Step 2: measure the drop.* Input went from 4,914 to 2,077 tokens, which is 2,837 fewer. The saving shows on the turn after the compaction, and this is why per-turn usage does not climb in a straight line.

*Step 3: explain the timing.* In this workflow the context reset automatically once several tickets had produced 5k+ tokens of tool results.

*Step 4: check the totals.* The run ended after 26 turns and 2 compactions with 82,171 input tokens and 4,275 output tokens. Their sum is the reported total of 86,446.

These numbers describe SDK-based compaction, which suits older models or a cheaper summarization model. Server-side compaction is the recommended route on Opus 4.6.